**An array of `tool_result` blocks in MCP sampling**

An array of `tool_result` blocks in `content` lets one user message return several tool outputs during Model Context Protocol (MCP) sampling. Each block has its own `toolUseId`:

```json
{
  "role": "user",
  "content": [
    {
      "type": "tool_result",
      "toolUseId": "call_123",
      "content": [{ "type": "text", "text": "Result 1" }]
    },
    {
      "type": "tool_result",
      "toolUseId": "call_456",
      "content": [{ "type": "text", "text": "Result 2" }]
    }
  ]
}
```

Putting a text block such as `{"type": "text", "text": "Here are the results:"}` into that outer array makes the message invalid. Sampling, which gives servers LLM completions through the client, is deprecated as of protocol version 2026-07-28: new implementations SHOULD NOT adopt it, and existing ones SHOULD migrate to LLM provider APIs.